Zapier for Real Estate, a plugin in the Claude marketplace, works through Zapier with seven named products: Brivity, Sierra Interactive, Wise Agent, BoomTown, Real Geeks, Homebot and Fello. Its listing gives these separately from Follow Up Boss, kvCORE and Lofty, the three products in which it says the plugin works real estate leads and deals.